A platform administrator watches Claude Code traffic through a proxy and an OpenTelemetry (OTEL) dashboard. When a developer's session spawns several subagents, she sees a burst of API requests and cannot tell which agent sent which, or which agent started it.

Claude Code 2.1.139, released May 11, 2026, added identifiers in both places. API requests from subagents began carrying two headers:

```
x-claude-code-agent-id
x-claude-code-parent-agent-id
```

In telemetry, `claude_code.llm_request` OTEL spans gained the attributes `agent_id` and `parent_agent_id`. She can log the two headers at the proxy and group the spans by the two attributes in her dashboard. That lets her attribute each request to a subagent and connect the subagent to its parent, provided the developers run 2.1.139 or later.